Late defects force people to check Claude's work multiple times. To catch them sooner, a team can instruct Claude in `CLAUDE.md` to finish the build, tests and lint before reporting completion, leaving engineers to handle stuck points and decisions. A further step adds pre-PR verification loops: `/code-review` looks for bugs, and `/verify` confirms the change works in the app. Evals, test cases that use real tasks, reveal whether a setup change helped or hurt. Anthropic suggests these as the Walk and Run levels of the Test stage in "The path to an AI-native SDLC".